**Test setup** and Anthropic's daily check both verify an Amazon S3 bucket used as customer-owned storage with Enterprise Frontier Safeguards (EFS), which is in beta. They send some requests in which the external ID or the source identity (the value naming the kind of work) is missing or wrong. Your IAM roles must refuse these requests, so the refusals are expected. A refusal is unexpected when the request has your external ID and a source identity that the role accepts. That case might mean an AWS organization policy blocks Anthropic.